**`render()` and the superseded state**

The `render()` function of an MCP App widget should show when the widget has been superseded, meaning that a newer copy exists in the Claude conversation. It disables buttons and displays a banner directing the user to the newest instance. In this TypeScript example, `card`, `badge` and `addButton` are elements in the widget's DOM, and `superseded` holds the election result:

```ts
function render() {
  card.classList.toggle("superseded", superseded);
  badge.textContent = superseded ? "Superseded" : "Live";
  addButton.disabled = superseded;
}
```